The browser and computer use SDK toolsets, Python and TypeScript classes that let Claude work in a browser or on a desktop, share one model list across the Claude API, Claude Models on Google Cloud (Anthropic managed and Google managed), and Microsoft Foundry (hosted on Anthropic). On those platforms, Messages API support is in beta for Claude Fable 5.2, Mythos 5.2, Fable 5.1, Mythos 5.1, Fable 5, Mythos 5, Opus 5.6, Opus 5.5, Opus 5, Opus 4.8, Sonnet 5.6, Sonnet 5.5, Sonnet 5, and Haiku 5.5.